The automated tests on Amara's pull request failed overnight, and the logs run to thousands of lines. She is a data engineer with a deadline and would like the assistant she tags in the pull request to read those logs for her.

Claude Code Action supports this under one condition. Claude can access GitHub Actions workflow runs, job logs and test results on the pull request where it is tagged, provided the `actions: read` permission is configured. The action's documentation covers this setup under "Additional Permissions for CI/CD Integration". Once `actions: read` is in place, Amara can comment on her pull request with the trigger phrase, `@claude` by default, and ask about the failing job. The access described covers the pull request where she tagged Claude.